Sana leads a developer tools team whose engineers want to use Claude Code in their terminals, outside the desktop app. She would like to know whether anything is recorded when their installs fetch the company's settings, and for how long.

In an Enterprise Admin Console deployment, Anthropic records settings downloads by Claude Code outside Claude Desktop. Each record holds the user's Claude account ID, the time, and the Claude Code version.

Two conditions must both hold. The user must be someone the organization allows to sign in from Claude Code, and the **Report desktop usage to this organization** switch on the **Telemetry & updates** page must be on. The sign-in and the switch are both off by default, so a deployment that changed neither produces no such records. Anthropic keeps each record for 365 days, and the records can be deleted.